**Deleted a Claude Code background session, but its worktree folder is still in my repo. The folder has no `.git` file anymore. Are my commits gone?**

The commits are safe. When a worktree directory that Claude created inside your repository no longer has its `.git` file, deleting the session leaves the directory on disk for you to remove. This holds whether you deleted the session with `Ctrl+X` twice in agent view (the `claude agents` screen, in research preview) or with `claude rm <id>`.

The worktree's branch stays in the repository, so every commit on that branch is still there. Background sessions put the worktrees Claude creates under `.claude/worktrees/`, and you can remove the leftover directory yourself once you no longer need what's in it.